**Debugging conventional software compared with debugging an AI agent**

Observability is one of five design practices in Anthropic's guide "Building effective AI agents," phrased there as building observable systems that explain themselves. The other four are starting simple and scaling intelligently, choosing the right model for the job, practicing modular design, and extending capabilities with Agent Skills.

| | Standard practice | What AI agents add |
|---|---|---|
| Tooling | Structured logging, centralized monitoring, distributed tracing | Challenges that traditional application performance monitoring tools weren't designed to handle |
| Evidence after a failure | A stack trace | Prompt chains, model decision paths, retrieval contexts, token consumption and the entire reasoning workflow |
| Question to answer | What happened | Also why the model made specific decisions and how context flowed through multi-step reasoning chains |

The guide traces the difference to one core issue: AI systems are non-deterministic and their reasoning is opaque. Applications built on AI often behave like black boxes, agents add further layers of complexity, and traditional debugging often falls short when the core logic runs inside a neural network.

Even the simplest architecture involves many steps. A single-agent system runs a continuous loop of perceiving the environment, deciding next steps and acting. After a user hands over a task, the agent plans, executes actions with its available tools, observes the results and adjusts. It keeps cycling until it finishes or meets a stopping condition like "pause here for human review." When such an agent fails or behaves unexpectedly, examining a stack trace is not enough, and the team needs visibility into the reasoning workflow as a whole.